**Q: We have no CMMS connector. I assume the Claude for Manufacturing gaps list will just flag breakdown diagnosis, since that's the skill that takes the biggest hit?**

A: It has to flag more than that. The gaps list is the `onboarding` skill's report of what is still missing after setup and what it limits. The skill requires that list to name every affected skill recorded in its degradation map (in `reference/config-profile.md`), not only the most affected one. A missing CMMS (maintenance system) connector is the skill's own example: it affects `breakdown-diagnosis` and also the maintenance-work-orders-in-progress line of `daily-production-report`, among others. Both should appear in your gaps list, along with the rest that the map lists.